**Disabling the `ToolSearch` tool in Claude Code**

`ToolSearch` is the Claude Code tool behind MCP tool search, the on-demand loading of MCP tool definitions, and it can be disabled on its own. Deny it in your permissions:

```json
{
  "permissions": {
    "deny": ["ToolSearch"]
  }
}
```

Leaving it out of the `--tools` option has the same effect. MCP tools then load upfront, but a request can still carry a placeholder `defer_loading` entry, and an LLM gateway may reject that entry.